**All our Claude Sonnet 5.5 calls pass through a gateway that another team runs. My app is strictly append-only, so preserved thinking can't bite me, can it?**

It can. Preserved thinking on the Claude API checks each replayed `thinking` block against the `system` prompt, the set of `tools` and the earlier messages in the request that arrives. If that proxy alters any of those parts between requests, the change is an edit, even though your code never made it. Two other indirect routes work the same way: a URL whose underlying bytes change, and an MCP tool list that isn't pinned and comes back different mid-conversation. Rule out all three before you conclude that there's nothing to migrate, because an enforced mismatch returns a 400 by default.